**Q: I learn best from examples. Say I want Claude to check whether 20 employees stayed within budget, and I have a tool that looks up expenses. How does programmatic tool calling on the Claude API change that job?**

Traditional tool use handles this with 20 separate model round trips, and thousands of expense line items land in Claude's context along the way. Programmatic tool calling lets Claude write one script that runs in a code execution container. That script performs all 20 lookups, filters what comes back, and returns only the employees who went over their limits. The material Claude has to reason over drops from hundreds of kilobytes to a few lines. The feature requires the code execution tool at version `code_execution_20260120` or later.